Bringing a new client into SearchAtlas can start in either of two ways with the SearchAtlas Toolkit plugin for Claude. If a SearchAtlas brand vault already exists, the full brand data can be pulled from it automatically; alternatively, a brand vault can be built from manually entered information. Both paths are supported by a guided wizard, the `/onboard-client` command.